Existing test suites often call internal functions of the original language's code, and those functions won't exist after a port. A migration therefore needs a check that can assess the old code and the new code on equal terms; otherwise there is no way to measure success or know when to stop. Anthropic's July 2026 guide "How Anthropic runs large-scale code migrations with Claude Code" calls this a strong judge and treats it as a prerequisite to starting.